**Giving Managed Agents sessions an `xoxp-...` token for Slack's MCP server**

An access token for `https://mcp.slack.com/mcp` that expires at `2026-04-15T00:00:00Z` belongs in a vault, the credential store that Claude Managed Agents (beta) sessions attach. Java code describes the token with `BetaManagedAgentsMcpOAuthCreateParams`, sets that as `auth`, and saves it through `client.beta().vaults().credentials().create`. Below, `refresh` is an already built `BetaManagedAgentsMcpOAuthRefreshParams` with the token-refresh settings.

```java
var auth = BetaManagedAgentsMcpOAuthCreateParams.builder()
    .mcpServerUrl("https://mcp.slack.com/mcp")
    .accessToken("xoxp-...")
    .expiresAt(OffsetDateTime.parse("2026-04-15T00:00:00Z"))
    .refresh(refresh)
    .build();
var params = CredentialCreateParams.builder()
    .displayName("Alice's Slack")
    .auth(auth)
    .build();
client.beta().vaults().credentials().create(vault.id(), params);
```